Six optional additions can build on a working Slack-to-Claude bridge: mounting a GitHub repo, MCP tools, outcomes, a multiagent setup, a memory store, and custom tools. Claude is not meant to add them unprompted or early. It waits until the basic bridge functions, then lets the user choose among them or decline them all. This ordering is laid down in the CLAUDE.md project instructions of the Slack × Claude Managed Agents quickstart in the anthropics/claude-quickstarts repository.